**Q: We access Claude through Claude Platform on AWS and host our own sandbox for Claude Managed Agents. Last time I checked, I couldn't list the work waiting for that sandbox from AWS. Is that still true?**

That changed on June 10, 2026, when the endpoint that lists pending work for a self-hosted sandbox became available on Claude Platform on AWS:

```
GET /v1/environments/{id}/work
```

Access to it is controlled through IAM. The action that authorizes the call is `GetEnvironment`, so the identity that checks for pending work needs that action in its policy. If the request is denied, confirm first that `GetEnvironment` is allowed.